**Prompt-based trimming for the Claude advisor tool**

Prompt-based trimming shortens the guidance that an advisor model gives an executor model through the beta advisor tool (`advisor_20260301`, Messages API). Of the placements Anthropic tested, a line in the user message that addresses the advisor worked best:

```text
(Advisor: please keep your guidance under 80 words. I need a focused starting point, not a comprehensive plan.)
```

An agent framework can prefix the line once and leave it in place. The advisor can run past the stated number, because the limit is soft, so request roughly 80 percent of the true ceiling.